**Cancel-by deadlines in the next 90 days**

Ninety days is the look-ahead window for cancel-by deadlines, and the results come sorted into groups by urgency. Older contracts can be missing from the list: agreements signed before installation require a one-time scan, because tracking covers only those reviewed through the plugin or bulk-loaded from a CLM (contract lifecycle management system). The list comes from the Commercial Counsel plugin (`commercial-legal`) in Anthropic's claude-for-legal GitHub repository, through this command:

```
/commercial-legal:renewal-tracker
```